A veterinary-clinic scheduling app runs on the Claude API, and its lone backend developer has collected a dozen throwaway scripts. One prints the available models, another looks at uploaded files, and each needs a virtual environment activated before it answers a ten-second question.

The Anthropic CLI, a command-line program named `ant`, replaces that collection. It exposes every Claude API resource as a shell subcommand, so the developer can reach a resource from the terminal without writing a program first. Checking the models becomes one line:

```sh
ant models list
```

Agents, environments, skills, vaults and files are reachable as subcommands too. The CLI talks to the same API that the clinic app's SDK code uses, which suits it to ad-hoc inspection while the scheduling logic stays in the application.